An admin screen for a school scheduling assistant should display which tools a connected calendar server reported, and the developer was about to write a separate client just to ask. The MCP connector (beta), which connects the Messages API to remote Model Context Protocol servers, can report this itself. Under the `mcp-client-2026-09-15` or `mcp-client-2026-11-21` beta header, whenever the API asks a server for its tools while producing a response, that response opens with an `mcp_tool_listing` block:

```json
{
  "type": "mcp_tool_listing",
  "mcp_server_name": "example-mcp",
  "tools": [
    {
      "name": "echo",
      "description": "Returns the text it receives.",
      "input_schema": {
        "type": "object",
        "properties": { "text": { "type": "string" } },
        "required": ["text"]
      }
    }
  ]
}
```

There is one block per server asked, identified by `mcp_server_name`. Every entry in `tools` gives a `name`, a `description` and an `input_schema`.